Printing every message batch ID from the Claude API takes a single loop in Go, with no page handling written by hand. The Anthropic Go SDK requests additional pages on its own while the loop runs, and any error is read from the iterator after the loop ends rather than from the initial call. The method that does this is `client.Messages.Batches.ListAutoPaging()`, which takes `anthropic.MessageBatchListParams`:

```go
iter := client.Messages.Batches.ListAutoPaging(context.TODO(), anthropic.MessageBatchListParams{
	Limit: anthropic.Int(20),
})
for iter.Next() {
	messageBatch := iter.Current()
	fmt.Println(messageBatch.ID)
}
if err := iter.Err(); err != nil {
	panic(err.Error())
}
```